**Q: A session ran for hours on self-hosted Claude Managed Agents and its cost showed nothing for all that time. Is runtime free by default?**

In the server's cost calculation, yes. `pricing.session_runtime_per_hour` defaults to `"0"`, so running time adds nothing to the cost that the server computes for session budgets. To count it, set a price in US dollars per hour that a session runs. Like every price in the settings file, it goes in quotes:

```yaml
pricing:
  session_runtime_per_hour: "0.25"
```

The `"0.25"` is only an example rate. The environment variable for this setting is `CMA_PRICING__SESSION_RUNTIME_PER_HOUR`. Token prices are configured separately under `pricing.models`, which defaults to Anthropic's list prices as of your server's release. Restart your servers after you edit the file.